**Worked example: one invoice exception through an eval trial**

Anthropic's article "Don't let infrastructure slow down your agent build" (December 14, 2026) follows a hypothetical agent for a manufacturer's accounts payable team. The agent investigates supplier invoices that don't match their purchase order or goods receipt. Tracing a single test case shows how the parts fit.

The case begins as ordinary business. An exception arrived, a person investigated it, and the resolution was saved in the same system. That closed record is already a worked example, holding an input and a human decision, and a frozen copy of the data preserves both as ground truth. Cases like it let a handful of handwritten tests expand to a representative sample without a redesign.

Next the record is labeled and transformed to fit the pre-defined schema, often with subject matter experts giving feedback. Its resolution, and anything recorded afterward, is hidden for the run so that the agent has no way to look up the answer.

The evaluation harness, which runs and scores test cases, loads the case and starts a trial on the agent runtime. At start, the runtime fetches the eval environment's credential from the company's secrets vault; the credential is never written in the agent's code or config. The agent then sends its tool calls to one URL, the MCP gateway. The gateway checks identity, authorizes each tool, logs the call and, reading the credential, routes it to the snapshot rather than production.

Any changes the agent makes are saved to a log instead of real systems. When it finishes, the harness runs the graders against that log and writes results to the observability platform. The article says this whole cycle should be possible with one command.